Adding a server-side sandbox to a Messages API request means accepting that what passes through it is stored for a time, namely up to 30 days for container data. Developers checking which Claude Platform features qualify for zero data retention should therefore count this one out. The feature is the code execution tool, and a `/v1/messages` request becomes subject to its "Not eligible" status through a tool definition such as this one, written for the Python SDK:

```python
tools=[{"type": "code_execution_20250825", "name": "code_execution"}]
```